**Availability of thinking with tool use on Claude Platform**

Claude Platform's thinking with tool use lets Claude reason in thinking blocks while it calls tools, and its status is stable. That stable status holds on the Claude API, Amazon Bedrock, Amazon Bedrock's bedrock-runtime, Claude Platform on AWS, Microsoft Foundry, and Claude Models on Google Cloud in both the Anthropic managed and Google managed forms. The feature is eligible for zero data retention (ZDR), with one caveat: restrictions apply to Covered Models.